The initiating-coverage report template in Anthropic's financial-services repository describes professional equity research as extremely information-dense. It sets a target of 60-80% page coverage with minimal white space. Each page of the report should hold 2-4 distinct elements, meaning tables, charts and text blocks, and charts should be embedded inline within text paragraphs.